**14 legal project management skills to start from**

Fourteen legal project management skills, practice-agnostic and so not tied to one practice type, make up the collection that the Legal Builder Hub plugin's `registry-browser` skill describes as a good starting point for browsing community legal skills. Its list of default registries has one named entry, with room reserved for more as the ecosystem grows. That entry is lpm-skills, listed in the skill's file in Anthropic's GitHub repository anthropics/claude-for-legal.